A custom tool definition looks the same whether or not the application uses it with async tools on the Messages API (Claude Opus 4.8 and newer models). It has a `name`, a `description` and an `input_schema`, with no async flag:

```json
{
  "name": "run_tests",
  "description": "Run the test suite of one package. A run takes minutes.",
  "input_schema": { "type": "object", "properties": { "package": { "type": "string" } }, "required": ["package"] }
}
```

This `run_tests` tool takes a required `package` string. A call to it becomes async only when the application answers with a `tool_result` whose `status` is `"running"`.